**Injecting video with the Zoom Video SDK on Linux**

Five callbacks cover video injection in the Zoom Video SDK for Linux. An application obtains its `IZoomVideoSDKVideoSender`, the supported capabilities (`supportCapList`, a vector of `VideoSourceCapability`) and a suggested one (`suggestCap`) from `onInitialize`. A supported list and suggestion also come with `onPropertyChange(supportCapList, suggestCap)`. The remaining three, `onStartSend()`, `onStopSend()` and `onUninitialized()`, take no arguments. According to the Zoom plugin's reference (anthropics/knowledge-work-plugins), the interface declaring them is `IZoomVideoSDKVideoSource`.

```cpp
virtual void onInitialize(IZoomVideoSDKVideoSender* sender,
                         IVideoSDKVector<VideoSourceCapability>* supportCapList,
                         VideoSourceCapability& suggestCap) = 0;
```